**Did I misconfigure something? My summaries aren't arriving word by word on Claude Opus 5.6**

*I've set `display` to `"summarized"` and checked the request three times. Before I dig further, is my request wrong?*

Your request isn't the cause. With `"summarized"`, the `thinking` field of a block holds a summary of Claude's reasoning, and when that summary is delivered depends on the model. Claude Opus 5.6 and Claude Sonnet 5.6 deliver it after the reasoning in that block has ended. The rule applies per `thinking` block, so in a response with several blocks, each summary waits for its own block's reasoning to finish. The Claude API has no request setting that makes these two models stream a summary mid-thought. For feedback during the wait, request thinking titles instead, or stream the beta estimated token count.